**Filling in recent maintenance work when the export is old**

A technician whose maintenance export predates the breakdown has three ways to supply what is missing. One is triggering a fresh export on demand before the diagnosis runs. Another is pasting or uploading the asset's work orders. The last is simply describing recent work in conversation, which is treated as real evidence. All three options are built into `breakdown-diagnosis`, the machine-failure skill of the Claude for Manufacturing plugin, which states that any single one recovers most of the value lost without a CMMS (computerized maintenance management system) connector.